`social-media-scheduler` is a skill in the JuzPost - Social Media Scheduler plugin for Claude. It drafts, schedules and publishes social media posts with JuzPost, and confirming with the user is part of how it works. The skill's description lists these destinations: YouTube, Instagram, Facebook, TikTok, X, LinkedIn, Pinterest, Bluesky, Threads, Tumblr and WordPress.